**Can auxi help Claude with a deck's narrative and new slides, or is it just formatting?**

It handles more than formatting. The auxi plugin in the Claude marketplace lets Claude review a PowerPoint deck's storyline and draft new slides with Darwin, the name the auxi listing attaches to its slide drafting and to tools such as `darwin_generate_slides` and `darwin_add_slides`. Storyline review and drafting sit alongside the plugin's other capabilities, which are checking a deck against brand guidelines and inserting content from an organization's library. Claude does this in your open presentation through the auxi add-in, so the add-in must be installed, running and signed in, with an active auxi license.